**Protecting your ability to review requests afterward**

Later review is lost for any request that never received a Transcript. In a Claude Platform workspace that uses Enterprise Frontier Safeguards (beta), that loss depends on the state of one setting at the time the request is sent. If the setting is off, no Transcript exists for your team to go back to. The setting is the Compliance API: verify it ahead of your first request and leave it on.